**`LoggingSpanExporter` with the Anthropic Java SDK**

`LoggingSpanExporter` is the OpenTelemetry exporter used to print each Anthropic Java SDK span to the console. It is wrapped in a `SimpleSpanProcessor` and added to an `SdkTracerProvider`. That provider is registered globally before the client is created with `AnthropicOkHttpClient.fromEnv()`, and it is closed once the calls are done.

```java
var tracerProvider = SdkTracerProvider.builder()
    .addSpanProcessor(SimpleSpanProcessor.create(LoggingSpanExporter.create()))
    .build();
OpenTelemetrySdk.builder()
    .setTracerProvider(tracerProvider)
    .setPropagators(ContextPropagators.create(W3CTraceContextPropagator.getInstance()))
    .buildAndRegisterGlobal();

var client = AnthropicOkHttpClient.fromEnv();
// ... make calls ...
tracerProvider.close();
```